# FAQ: getting servers into the MCP Inspector without writing JSON

**My servers are already configured in another app. Must I retype them?**
No. The MCP Inspector's web client imports an existing client config from Claude Desktop, Cursor, Cline or VS Code.

**What if the server isn't in any client config yet?**
The web client has two more routes: importing a registry `server.json`, and importing a server from its Server Card.

**What does the catalog remember about a Server Card?**
Only where the card came from. The entry's `serverCard` field takes one of two forms. `{ "kind": "url", "cardUrl" }` points to a card by URL, and `{ "kind": "inline", "catalogUrl", "identifier" }` locates a card that is inline in a catalog. The card's content isn't stored.

**What format does the Inspector's server list use?**
Catalogs (the Inspector's writable list) and config files (read-only) share the familiar MCP client layout, an `mcpServers` object keyed by server name. A stdio server is described by the command that starts it:

```json
{
  "command": "node",
  "args": ["build/index.js"],
  "env": { "API_KEY": "..." }
}
```

**Where do Inspector-specific settings go?**
They sit in the same entry as the connection details. In this HTTP entry, fields such as `protocolEra`, `modernLogLevel` and `roots` follow `type` and `url` directly:

```json
{
  "type": "http",
  "url": "https://api.example.com/mcp",
  "protocolEra": "modern",
  "modernLogLevel": "info",
  "headers": { "X-Tenant": "acme" },
  "roots": [{ "uri": "file:///Users/me/project", "name": "project" }]
}
```